While tidying up authorized apps in Sentry, Oluwaseun revoked a grant he didn't recognize. The next morning his team's automated fixer could no longer read issues.

His team runs the Sentry autofix quickstart from anthropics/claude-quickstarts, where Anthropic normally refreshes the Sentry token kept in an Anthropic vault. That refresh stops working when someone revokes the grant in Sentry, when the Sentry session behind it lapses, or when Sentry rejects the refresh token. The next Managed Agents session then fails with `mcp_authentication_failed_error`, and any webhook the team has registered receives `vault_credential.refresh_failed`.

The remedy is to sign in again:

```bash
npm run sentry-login
```

The command archives the old credential and stores a new one in the vault. It doesn't help when the cause is an organization that rejects user-bound OAuth tokens.